`CLAUDE_CODE_DISABLE_NESTED_SESSION_ID` is a variable for self-hosted runners, added in Claude Code 2.1.317 on November 3, 2026. Set to `1` on a self-hosted runner, it makes a `claude -p` run inside a session use that session's ID and transcript, which is how earlier versions of Claude Code behaved.

```
CLAUDE_CODE_DISABLE_NESTED_SESSION_ID=1
```